**I was browsing the Claude plugin marketplace and came across one called NightVision. I'm fairly new to application security, so what would I actually be able to do with it?**

The NightVision plugin puts the NightVision platform's security scanning directly into your development workflow, and you drive it through natural language. NightVision itself is a white-box-assisted DAST (Dynamic Application Security Testing) and API Discovery platform that finds exploitable vulnerabilities in web applications and REST APIs. With the plugin you can do four kinds of work: configure scans, triage the findings, discover APIs, and set up CI/CD integrations. For example, you could ask it, "Set up a NightVision scan for my web app at https://myapp.com".